The first risk detection check in self-hosted Claude Managed Agents starts immediately when an administrator turns the feature on. Risk detection reviews agent sessions for risks, so the check sends the content of recent sessions to your inference provider. The calls that the check makes to the provider are billed to you.